**Entry-level `speed` overrides request-level `speed`**

In Claude API server-side fallback, where the API retries a refused request on another model, a `speed` written on a fallback entry wins over the `speed` of the request. The entry below runs at standard speed even when the request says `speed: "fast"`:

```json
{"model": "claude-opus-4-8", "speed": "standard"}
```

The override is out of reach with `fallbacks: "default"`, since no entry can set `speed` in that configuration. Naming the fallback models yourself is the requirement for picking a speed per attempt.